# How to give a quiet stream more time in the Anthropic Java SDK

Use these steps when a Java application asks the Claude API for a lengthy answer and the stream may go several minutes without sending anything.

**1. Confirm that the call streams.** A streaming request receives the response piece by piece, and it is the suggested choice for longer-running work. The alternative, a non-streaming call with a large `maxTokens`, risks an idle connection that certain networks will cut, leaving a failure or timeout and no response from Anthropic.

**2. Identify the default that applies.** The 10-minute default timeout belongs to non-streaming requests. Once a stream is under way, the relevant default is 5 minutes: the stream fails after that much time passes with no data.

**3. Build a read limit.** The read limit is the permitted stretch without data. Express it as a `Timeout` object:

```java
Timeout.builder().read(Duration.ofMinutes(15)).build()
```

Pass this object as the `timeout` of the streaming request. The stream may now stay quiet for 15 minutes in place of 5.

**4. Remove the limit only if that is intended.** A read value of `Duration.ZERO` means no limit at all:

```java
Timeout.builder().read(Duration.ZERO).build()
```

**5. Check for a whole-request timeout.** A plain duration such as `Duration.ofSeconds(30)` given as the `timeout` measures the entire request. It ends any stream that outlasts it, so a healthy stream still sending data at the 30-second mark is stopped too. When the goal is to tolerate longer gaps between data, the `read(...)` form from step 3 is the setting that addresses it.